A developer sends Claude Fable 5.1 a chart packed with small labels and overlapping series, and the reply skips some of the fine detail. On complex visual inputs like this one, the model performs best when it can analyze the picture, cut out part of it, and check that part visually, repeating the cycle several times. The change to make is therefore in the toolset: provide Claude Fable 5.1 with tools to crop and zoom.